A developer building a tutoring bot for chess clubs is about to make up passwords by hand and paste them into his container configuration.

The Docker Compose stack of self-hosted Claude Managed Agents has a place for them: Compose reads the stack's secrets from a `.env` file beside `docker-compose.yml`. This command creates the file and generates three of the values with `openssl`:

```bash
(umask 077; set -C; cat > .env) <<EOF
CMA_PG_USER=cma_server
CMA_PG_PASSWORD=$(openssl rand -hex 32)
ANTHROPIC_API_KEY=sk-ant-...
CMA_SERVER__API_KEY=$(openssl rand -hex 32)
CMA_STORE__CREDENTIALS_ENCRYPTION_KEY=$(openssl rand -base64 32)
EOF
```

He then opens `.env` in an editor and replaces `sk-ant-...` with his Claude API key. When he comes back to this development stack next week, the file from the earlier run will be there. He keeps it and skips the command.